**Briefing: How a Sample Claude Code Prompt Handles Accounts and Input**

**Subject.** Anthropic's guide "Scaling agentic coding across your organization" includes a sample Claude Code prompt for a user-management REST API. This briefing covers what that prompt requires for stored user data, security, input checks and errors.

**Stored data.** Every field of the User entity is listed with its type and constraints:

```
{
  id: "UUID primary key",
  email: "unique, validated email address",
  password_hash: "bcrypt hashed password",
  first_name: "required string, 2-50 characters",
  last_name: "required string, 2-50 characters",
  role: "enum: 'user' | 'admin', default 'user'",
  status: "enum: 'active' | 'inactive' | 'suspended', default 'active'",
  email_verified: "boolean, default false",
  last_login: "timestamp, nullable",
  created_at: "timestamp, auto-generated",
  updated_at: "timestamp, auto-updated"
}
```

**Security rules.** A password needs at least 8 characters, including an uppercase letter, a lowercase letter, a number and a special character. Rate limiting allows each IP address 5 login attempts per 15 minutes. JWT (JSON Web Token) tokens expire after 1 hour and refresh tokens after 7 days. Inputs must be sanitized against XSS (cross-site scripting) and SQL injection, CORS (cross-origin resource sharing) must be configured for frontend integration, and requests must be logged for security auditing.

**Input checks.** Five validations are named. Email format is checked with a proper regex, required fields are checked on all inputs, and data types and lengths are constrained. Duplicate emails are prevented, and the password confirmation must match during registration.

**Errors.** All endpoints share one error response format and use appropriate HTTP status codes from the set 200, 201, 400, 401, 403, 404, 409 and 500. Messages are to be detailed in development and generic in production, and request validation errors carry field-specific messages.